"undefined undefined undefined" scrolls across the screen of a wine-pairing assistant. Its developer guessed where each piece of live text sits in the JSON from Claude Managed Agents, and guessed one level too shallow.

With event deltas (beta, header `managed-agents-2026-04-01`), each fragment of a previewed `agent.message` arrives in an `event_delta` event:

```json
{
  "type": "event_delta",
  "event_id": "sevt_01abc...",
  "delta": {
    "type": "content_delta",
    "index": 0,
    "content": {
      "type": "text",
      "text": "Try a dry Riesling"
    }
  }
}
```

The words are at `delta.content.text`, next to `delta.content.type`, which is `text`. `delta.index` gives the content block being extended, and `delta.type` is `content_delta`. The top-level `event_id` names the event that the fragment extends. The client appends the text to the entry at `(event_id, delta.index)`, creating that entry on the first delta for an index, and later replaces the preview with the buffered `agent.message`.